For a cache probe, failure has one definition: the second request read nothing from the prompt cache. The probe is a scratch script that sends two byte-identical requests to the Claude API, spending real tokens on both. When `cache_read_input_tokens` comes back as zero on the second one, the script exits with a non-zero code. In plain Python, with `second_usage` standing for a dictionary of the second response's usage meters, the check looks like this:

```python
import sys

if second_usage["cache_read_input_tokens"] == 0:
    sys.exit(1)
```